**Claude Code halts where it once carried on**

Arjun signs in to Claude Code with his company's Team plan login. Months ago he also signed in through the Console for an experiment, and that sign-in is still saved on his laptop. One morning Claude Code stopped when his work login ran out, although earlier expirations had passed without interrupting him.

This is intended behavior. Claude Code 2.1.340 (December 8, 2026) changed Claude Code to usually stop when a Team or Enterprise login expires, instead of continuing on a saved Console sign-in. Previously, work like Arjun's could carry on under the saved Console sign-in. To continue, he signs in to his Team account again with `/login`.

The change applies to Team and Enterprise logins, and the word "usually" matters: stopping is the normal result, not a guarantee for every case.